**Three questions before a legal summarizer goes live**

What happens if a summary is wrong? Can the system read each kind of file that users will submit? Will a large collection finish in acceptable time? A tested prompt answers none of these. They correspond to the three points to settle when moving Claude legal summarization into production: guarding against legal liability from summary errors, handling all expected document formats, and parallelizing API calls to Claude while staying within Anthropic's rate limits.